**Async tool conversation: request by request**

An async tool conversation on the Claude API, such as `claude-opus-5-6` using a custom `run_tests` tool that takes 4 minutes, needs three requests.

1. The application sends the user's task, and Claude calls `run_tests`.
2. Right away, the application returns a result with `status: "running"`. Claude says that the tests are running and calls `wait`.
3. When the tests finish, the application sends a result for `wait` and a second `run_tests` result with the outcome. Claude reports which test failed.

The `wait` call stays unanswered between steps 2 and 3.